Poorly defined categories limit how well Claude can route customer support tickets, and sharper definitions raise its effectiveness, because the relationship between the two is directly proportional. A developer aiming for accurate classification should therefore put care into the set of labels that capture what each customer wants, for example technical issue or service request. That set is the list of user intent categories, and defining it well is crucial.